Oskar, a backend engineer, wrote instructions telling Claude to pack twenty Google API calls into one HTTP request to save round trips. In Slack, the combined request is refused, though each call works on its own.

His Google Cloud identity in Claude Tag's federated agent access has **Block requests that mint new credentials** on, which is the default. With it on, Agent Proxy refuses HTTP batch requests, meaning a path that starts with `/batch`, before they reach Google. Oskar should have Claude send each call separately.

The same block refuses Google's OAuth 2.0 token endpoint (`oauth2.googleapis.com/token`), any request framed as gRPC, gRPC-Web, or `$rpc`, and requests with a form body, such as a `POST` sent as `application/x-www-form-urlencoded` or `multipart/form-data`. These refusals apply whatever IAM would allow, and they are current behavior that may change.